Only three items from the growth analysis reach the one-page weekly brief in Anthropic's Small Business plugin: one sentence explaining the period, the largest funnel drop-off, and any product that is carrying the whole trend. The analysis itself is a dashboard of five views built by the `growth-pulse` skill, and that dashboard stays out of the merged page. This handoff rule comes from Step 1 of the `marketing-monday` skill.